For the third time today, a freelance developer named Yusuf sees `EACCES: permission denied` when he opens a Claude Code background session. He has been retrying and isn't sure when to stop.

The error means Claude Code couldn't run its own binary to start the background service, the process that hosts background sessions. On an npm installation the usual cause is a reinstall replacing the binary, so the first remedy is to wait a few seconds, then open the session or dispatch again. When the message says Claude Code is being updated, he retries after the update finishes.

Yusuf should stop retrying if the error persists while no npm install is running. In that case his user account can't run the installed binary. He checks the permissions of the binary and of its directory, or he reinstalls Claude Code.